In an interactive Claude Code session, exhausting usage credits switches fast mode off but leaves the saved preference as it was. The way to re-enable it is the `/fast` command. This differs from the Agent SDK and from non-interactive mode with `--output-format stream-json`, where fast mode stays on. The interactive user learns of the change from a notification that reads "Fast mode disabled · Out of usage credits".